**Questions to ask through the Cloverleaf integration for Claude**

The Cloverleaf integration for Claude lets a user ask about the people they work with once a Cloverleaf account is connected. Its marketplace listing gives three sample prompts: "How do I work best with Dana?", "Help me prep for my 1:1 with my manager," and "How should I give this feedback?" According to that listing, Claude then looks up colleagues in the user's organization, pulls their assessment-based insights, and replies with specific, behavior-based guidance instead of generic advice.